**Q: When I resume a session, Claude Code sometimes seems to do start-up work before my hooks are in place. Has the TypeScript Agent SDK done anything about that race?**

It has reduced it. Version 0.3.321 of the Claude Agent SDK for TypeScript improved `resume` and `continue` so that the `initialize` request is read during boot. As a result, start-up work is less likely to run before your app's hooks are registered.

Two limits are worth knowing. The improvement was made for the bundled Claude Code binary, so that is the setup where you can count on it. It also lowers the likelihood of the race and does not promise to remove it, so avoid logic that assumes your hooks always precede every piece of start-up work.